**Recovering from "Remote Control was turned off by your organization's policy"**

After this Claude Code message, Remote Control (access to a local session from claude.ai/code or the Claude mobile app) stays off and does not reconnect by itself. Once your organization allows it again, run `/remote-control` inside the session or `claude remote-control` in your shell. Either one can still fail with `Remote Control is disabled by your organization's policy` until Claude Code on that machine has fetched the changed policy. An open session performs that fetch about once an hour.